**Q: What opt-in string turns on effort changes inside the `messages` array, and where does it go?**

The value is `mid-conversation-output-config-2026-07-01`. It enables per-message effort, the Messages API beta in which an empty `system` message carries a new effort level for later turns on supported Claude models. Normally you send it as a beta header, which the Python SDK takes through `betas`:

```python
client = anthropic.Anthropic()

response = client.beta.messages.create(
    model="claude-sonnet-5-6",
    max_tokens=4096,
    output_config={"effort": "high"},
    messages=[
        {"role": "user", "content": "Outline a cache eviction policy."},
        {"role": "assistant", "content": "Use LRU with a size cap."},
        {"role": "system", "content": [], "output_config": {"effort": "low"}},
        {"role": "user", "content": "Give it a short title."},
    ],
    betas=["mid-conversation-output-config-2026-07-01"],
)
```

Amazon Bedrock (`bedrock-runtime`, the InvokeModel API) is the exception. There the string belongs in the request body's `anthropic_beta` array rather than in a header:

```json
"anthropic_beta": ["mid-conversation-output-config-2026-07-01"]
```

A missing beta header produces a 400 error.